**Briefing: access, approvals and appearance in the Greenhouse plugin for Claude**

**Purpose.** The Greenhouse plugin in the Claude marketplace on claude.com applies recruiter workflows to a user's Greenhouse data. They include pipeline and source reviews, candidate status, a daily brief, the week's interviews, debriefs whose notes and stage moves are confirmed first, scorecard drafts based on the user's own notes, and an access check.

**Reading.** The plugin's listing says that reads respect the user's Greenhouse permissions. The configure skill makes access visible during setup. After checking the connection and matching the person's Greenhouse user, it lists their open reqs (job requisitions). It then shows which skills their MCP (Model Context Protocol) access unlocks and names the scopes, or grants of access, that a Site Admin must add.

**Writing and nudging.** In the listing's words, "skills preview each write or nudge and wait for your yes, and send nudges only through your own chat or email tool." A write is a change such as a note or a stage move, and a nudge is a message prompting someone to act. Both are shown to the user first.

**Appearance.** Most of the workflows are presented as a page. A separate skill, brand, applies the Greenhouse look to whatever is shown beyond plain prose. Its range covers spreadsheets, slide decks and documents, HTML pages and artifacts, charts, markdown tables, and diagrams in SVG or Mermaid.